Flat scores on an eval where a Claude agent is supposed to read a reference file have more than one explanation. The model may be unable to use the file, or the file may never reach the agent at all. Memory stores and tools carry the same ambiguity. A single end-to-end test, run once before any score is believed, separates a wiring fault from a model limit. In `/claude-api hillclimb` this is the probe proving that the mechanism is wired, and it must pass before round 1.